**Code review: a Claude Code PreToolUse hook that rewrites Edit calls**

This hook runs before Claude Code's `Edit` tool and is meant to make each edit replace all occurrences of a string. The submitted output was:

```json
{
  "decision": "approve",
  "reason": "Replace every occurrence",
  "updatedInput": {"replace_all": true}
}
```

**Deprecated fields.** Top-level `decision` and `reason` are deprecated for `PreToolUse`. Inside `hookSpecificOutput`, `decision: "approve"` becomes `permissionDecision: "allow"`, `decision: "block"` becomes `permissionDecision: "deny"`, and `reason` becomes `permissionDecisionReason`. `updatedInput` belongs in that object as well.

**Incomplete input.** `updatedInput` replaces the whole input object, so sending only `replace_all` leaves out the path and both strings. Include the unchanged fields alongside the modified one. Claude Code evaluates permission rules against the returned input.

```json
{
  "hookSpecificOutput": {
    "hookEventName": "PreToolUse",
    "permissionDecision": "allow",
    "permissionDecisionReason": "Replace every occurrence",
    "updatedInput": {
      "file_path": "/path/to/file.txt",
      "old_string": "original text",
      "new_string": "replacement text",
      "replace_all": true
    },
    "additionalContext": "A hook set replace_all to true for this edit."
  }
}
```

I added `additionalContext`, a string that goes into Claude's context alongside the tool result, so that Claude learns about the rewrite.

**Choice of decision.** Pairing `updatedInput` with `"allow"` auto-approves the changed call. Use `"ask"` if the user should see the modified input first. With `"defer"`, `updatedInput` is ignored. Leaving out `permissionDecision` has a risk in auto mode, which can deny the changed call.

**The blocking branch.** The script also exits with code 2 when it rejects an edit. That routes the same way as `"deny"`, and Claude sees the stderr message as the denial reason, so the message should say why the edit was refused.